An `allowed_domains` or `blocked_domains` list in Claude Managed Agents holds at most 64 domains. These lists sit on the `web_search` and `web_fetch` entries of the agent toolset and decide which hosts each tool may or may not reach. The cap applies to each list. It is one of the ways that web domain restrictions in Managed Agents, where they are in beta, differ from the same fields in the Messages API.